A release engineer is writing a saved Claude Code prompt that has to read files, edit them and run git. She wants the file itself to state which tools the prompt can use.

The `allowed-tools` field does this. It belongs in the YAML frontmatter, the settings block between `---` lines at the top of a slash command's Markdown file, and it specifies which tools the command can use. The value may be a string or an array. When the field is omitted, the command inherits from the conversation. The command-development skill in Anthropic's plugin-dev plugin says to use the field when a command requires specific tool access, and gives this example:

```yaml
---
allowed-tools: Read, Write, Edit, Bash(git:*)
---
```

Here `Bash(git:*)` means Bash with git commands only, which matches the shell access that her task needs.